**My stream from the Claude API went quiet and then failed well before 10 minutes. Isn't the Anthropic Python SDK's timeout 10 minutes?**

The 10-minute default applies to non-streaming requests. Streams follow a different rule in the Python SDK: once a stream has started, it fails by default after 5 minutes without any data arriving.

To change that limit, pass `timeout` to `with_options()` on the streaming request itself. A value of `None` removes the limit:

```python
stream = client.with_options(timeout=None).messages.create(
    max_tokens=1024,
    messages=[{"role": "user", "content": "Write a short story."}],
    model="claude-opus-5-6",
    stream=True,
)
```

The per-request form keeps the change contained. Setting `timeout` on the client has a wider effect, because it also alters the limit for your non-streaming requests.